A junior developer named Tomás is writing a script to list what is inside the Claude Tag Bundle his studio calls "Design Helpers". He put that friendly name into the URL and is now unsure whether it belongs there.

The beta Get Bundle Plugins endpoint of the Claude API returns the identifiers of the Plugins a Bundle holds, and it picks the Bundle by identifier. The route is `GET /v1/organizations/claude_tag/bundles/{bundle_id}/plugins`, with exactly one path parameter, `bundle_id`. That parameter is a string holding the Bundle's identifier, which starts with `capp_`. Tomás should swap the friendly name for that value:

```
GET /v1/organizations/claude_tag/bundles/capp_011CZkZjLP1cWxj5EtMmdgbq/plugins
```

Checking for the `capp_` prefix before sending the request is a quick way for his script to catch the same slip again.